**Q: Curious how the Small Business plugin's onboarding handles someone who's losing track of leads and isn't ready to hook up their CRM. What does that look like?**

Branch B of the example for smb-onboard, the onboarding skill in Anthropic's Small Business plugin, plays this out with Dev, a made-up design studio owner whose headache is customer follow-up. Claude names the functions it needs rather than platforms: "the two pieces I'd want are a CRM and your inbox."

Dev uses Pipedrive, which has no Cowork connector, and picks working from a CSV export of leads over a Zapier connection. Claude accepts the choice and says Dev can say "connect Pipedrive" later. It then moves on to email, so that it can surface customer threads waiting on a reply and draft replies, and Dev connects Gmail.